**Beyond editing events, what can Claude look up through Reclaim.ai when it's trying to work out a good slot?**

Reclaim.ai's Claude marketplace listing names eight scheduling and lookup tools. For availability there are find_open_time, suggested_times and get_schedule. The names focus_stats and get_user_preferences point to information about the user, while get_org_relationships and search_contacts point to other people, which fits the listing's example of finding time to meet with coworkers. The eighth is get_zoom_meeting_summary. The full set of names reads:

```
find_open_time
suggested_times
get_schedule
focus_stats
get_user_preferences
get_org_relationships
search_contacts
get_zoom_meeting_summary
```

The grouping here follows the tool names, since the listing provides the names without explaining each tool's inputs or outputs.